**The Python SDK ships a ready-made worker for self-hosted sandboxes. Can I just run that against Claude Models on Google Cloud (Anthropic managed)?**

Not on that platform. The `ant` CLI and the Python, TypeScript, and Go SDKs do ship prebuilt workers for Claude Managed Agents, but on Claude Models on Google Cloud (Anthropic managed), where self-hosted sandboxes are in beta, you write your own worker instead. A worker is the process that claims queued sessions and runs their tool calls on your infrastructure.

Yours calls the Environments Work endpoints directly and authenticates with Google Cloud credentials. Grant its identity `roles/claude.user` on the project, which includes every permission a worker needs, and keep those credentials out of reach of tool calls. Give it an ID that no other worker uses, and send that same ID in the `Anthropic-Worker-ID` header on every poll for work.